**Hugging Face listing in the Claude marketplace**

Hugging Face has an entry in the Claude marketplace at claude.com/marketplace/plugins/hugging-face. It gives Claude access to two things: information from the Hugging Face Hub, and Gradio AI applications, which the listing counts in the thousands. The tagline on the page reads "Access the Hugging Face Hub and thousands of Gradio Apps." A user adds it through the button labeled "Add to Claude", which opens in a new tab.